**`"attribution": false` in `settings.json`**

`"attribution": false` is a value for Claude Code's `settings.json`, added in version 2.1.281, that hides all commit and PR attribution.

```json
{
  "attribution": false
}
```

It carries a compatibility warning. Older versions of the CLI skip a settings file that holds this value. For that reason, a settings file shared across versions should keep the object form of `attribution`.